**Recognizing a missing or unavailable model**

When a session names a model that does not exist, or one that is unavailable, an application on the Claude Agent SDK for TypeScript can identify that failure by a specific error value. Older versions labeled it `'invalid_request'`, a generic value, so a check written for them needs updating. Release 0.3.144 changed both `StopFailure` hooks and assistant messages to carry this instead:

```ts
error: 'model_not_found'
```